**Q: I enabled "Auto-connect with your identity provider" on a managed MCP server, filled in Tenant ID like I do for our other entries, and now Claude Desktop won't load it. What did I get wrong?**

**Tenant ID** has to stay empty for this switch (`oauth.enterpriseManaged`, Claude Desktop 20.10192.0 or later). Start by registering an OAuth client at the connector's service. Then, in the server's entry, which is set to **Bring your own client**, fill in:

- **Client ID** from that registration
- **Authorization server**, with a single entry
- **Scope**, with at least one scope of the service's API

Claude Desktop doesn't load an entry that misses any of these requirements, so clear **Tenant ID** and check the other three fields.